Four kinds of problem in a prospect's account data can be flagged for the analyst team: an illegible/partial scan, a missing cost basis, a stale statement date and a duplicate account. Each entry names the account or holding, gives the flag and adds a note. In Claude for Financial Advisors, an Anthropic plugin, these entries go in the Data Quality Flags table of the prospect-intake skill's analyst handoff template.